Months ago, Samira tuned her repository's `claude.yml` workflow file by hand. Now she needs to configure the credential that the workflow uses, and she worries that rerunning the installer will replace her edits.

The Claude Code command `/install-github-app`, the quick setup for the Claude Code GitHub Action, accounts for this. If the repository already has a `claude.yml` workflow file, an update prompt appears in place of the usual workflow list. To keep her file, Samira selects **Skip workflow update (configure secrets only)**. Setup then configures the secret, which is the stored credential the workflow authenticates with, and her workflow file stays as she wrote it. On this path she also skips the final step of quick setup, in which a pull request with workflow files is normally created and merged.